**Got a Java method that already returns JSON text. Can my Claude tool hand that string straight back?**

Wrap it first. In the Anthropic Java SDK's beta tool runner, the lambda that executes a tool returns a `BetaToolResultBlockParam.Content`, not a bare string, and `BetaToolResultBlockParam.Content.ofString()` does the wrapping. The lambda can capture objects your application already has, such as a database client, an API wrapper or this service:

```java
static class WeatherService {
    String currentWeather(String location, String unit) {
        return "{\"temperature\": \"20°C\", \"condition\": \"Sunny\"}";
    }
}

WeatherService weatherService = new WeatherService();

BetaRunnableTool getWeather = BetaRunnableTool.of(
    GetWeather.class,
    input -> BetaToolResultBlockParam.Content.ofString(
        weatherService.currentWeather(input.location, input.unit)));
```

`GetWeather` is the input class, with public `String` fields `location` and `unit`. For a numeric result, convert it with `String.valueOf(...)` and pass that text to `ofString()`.